**`--ip-address-type ipv4` on the Claude apps gateway load balancer**

The `--ip-address-type ipv4` option creates the internal Application Load Balancer (ALB) in front of Claude apps gateway on AWS without the public-range AAAA records that a dual-stack internal ALB publishes. Those records matter because Claude Code's `/login` runs a private-network check that passes only if every address the gateway name resolves to is private. One public address produces this error:

```text
Gateway hosts must be on your organization's private network; <host> resolves to the public (or unrecognized) address <ip>
```

The alternative fix is to serve a separate internal-only DNS name that has no public AAAA record.